A cardiologist planning his first trial keeps getting the same question from colleagues: how many patients will he need to enroll? The Clinical Trial Protocol skill, a Claude Code skill in the anthropics/healthcare repository, includes interactive sample size calculation, which its README describes as statistical power analysis. The skill also makes research-driven recommendations, drawing on ClinicalTrials.gov and on FDA guidance documents. He can work through the calculation with the skill and arrive at a preliminary enrollment number for his draft. That number is not final. The README lists biostatistician review and sample size validation as required before proceeding with a clinical study, and says generated protocols do not substitute for professional biostatistician review. His next appointment is with his department's biostatistician, draft in hand.